**Which came first, the Claude SDK for C# or the one for PHP? And were they stable releases?**

PHP came first, by a little under two weeks. Anthropic launched the PHP SDK on August 27, 2025, and the C# SDK followed on September 8, 2025. Both were launched in beta, so neither date marks a stable release.

The code for each lives on GitHub under the `anthropics` organization:

- PHP SDK: `anthropics/anthropic-sdk-php` (https://github.com/anthropics/anthropic-sdk-php)
- C# SDK: `anthropics/anthropic-sdk-csharp` (https://github.com/anthropics/anthropic-sdk-csharp)

The beta label describes how the two SDKs shipped in late summer 2025. To see where each one stands today, open its repository.